A deploy script at an interior design studio has only two outcomes for a new Claude add-on: "rejected" or "all clear". The developer refining it needs to know which rejections concern the package and whether success includes the content check.

With the Plugins API for Claude Enterprise organizations, `POST /v1/organizations/plugins` (Enterprise Admin API key, `write:plugins` scope) returns `400` when the upload breaks the upload requirements. A request body over 200 MB gets `413` instead, so a bundle stuffed with large image files has its own status.

Success is not yet a scan verdict. When content scanning is on, the created plugin comes back with this:

```json
"content_scan": { "status": "processing", "assessment": null, "reason": null }
```

The verdict arrives later, asynchronously. The script should report "uploaded, scan running" and read the plugin again afterward, because `assessment` is set only once `status` is `completed`.